**`OTEL_LOGS_EXPORTER` and related settings: check before 0.20.0**

`OTEL_LOGS_EXPORTER` is one of three things that call for a headers and telemetry check when you upgrade self-hosted Claude Managed Agents to 0.20.0. The other two are the `inference.headers` setting and exported traces, and having any one of them is enough. An operator who skips the check might get a server that doesn't start, a server that exports its log, or MCP and model calls that are rejected.